A CNC programmer doubts a cycle time on a quote. He wants to know how it was worked out and whose feeds and speeds went into it. Two columns on the internal sheet of the quote-build skill, in the Claude for Manufacturing plugin, record both for every operation.

The Path column names the method: routing, actuals, CAM path, feature path or first principles. The Cutting data basis column holds `plant_library`, `estimator_entered`, `fusion_default` or n/a.

`plant_library` means the plant's `Cutting data` table or a named Fusion tool library. `estimator_entered` means that the estimator typed the values in this run and they were recorded. `fusion_default` demotes the operation to rung 4 on the skill's four-rung hours ladder and is labelled "library defaults, not plant data". If the programmer sees that value, the time did not come from his shop's numbers.